When a service account in the Claude API needs to be archived, the caller authenticates with an OAuth access token that has the `org:admin` scope; an Admin API key is not accepted for this action. The request uses the `POST` method, puts the account's ID in the path, and ends in `/archive`. The full form is `POST /v1/organizations/service_accounts/{service_account_id}/archive`, and the operation is called Archive Service Account.